**Since the Rust client is strongly typed, I guess I'm stuck waiting for a new release before I can send a parameter the builder lacks?**

You don't have to wait. Although the Anthropic Rust SDK (in beta) gives requests and responses types, it also lets you use Claude API features it has no types for. To add such a parameter to a request, call `extra_field()` on your params with the parameter's name and value, then send the request as normal:

```rust
let params = params.extra_field("new_parameter", true);
let message = client.messages().create(params).await?;
```

In this snippet `new_parameter` stands in for the real name of whatever parameter the API accepts, and `true` is an example value.